A bookkeeper is choosing which conference talks to look up. She is curious whether any builder has handed the tax side of selling into other countries to an automated assistant, since most talks she finds deal only with making the product.

The Code with Claude London session on building an AI-powered murder mystery game business with Claude lists that subject. According to its session description, the talk covers "Cross-border VAT compliance automated with Claude Code agent." VAT stands for value-added tax, and the tool named for the automation is an agent in Claude Code. This is the last of three topics in the description, following coherent multi-character narratives with interlocking clues and a generation pipeline for print-ready PDF kits. The session's URL title is "From idea to income: how I built an AI-powered murder mystery game business with Claude."